**I figured the Webull plugin for Claude has nothing for crypto, since its description talks about futures and options. True?**

That belief is mistaken. Although the descriptive text on Webull's Claude marketplace listing mentions futures and options data without naming crypto, the tool list on the same page includes three crypto tools:

- `get_crypto_bars`
- `get_crypto_instruments`
- `get_crypto_snapshot`

All three share the prefix `get_crypto_` and end in bars, instruments and snapshot. They sit alongside the plugin's account, analyst, event, futures and watchlist tools, on a listing whose tagline describes Webull as "Your Global Multi-Asset Trading & Analysis Powerhouse".